**Q: After creating an agent from Python, what's worth saving from the response? Total beginner with this API.**

Save its `id`. In the Anthropic Python SDK, an agent for Claude Managed Agents (beta, header `managed-agents-2026-04-01`) comes from `client.beta.agents.create(...)`, given a `name`, a `model` and a `tools` list:

```python
from anthropic import Anthropic

client = Anthropic()

agent = client.beta.agents.create(
    name="Release Agent",
    model="claude-opus-5-6",
    tools=[
        {
            "type": "custom",
            "name": "deploy",
            "description": "Deploy a Git branch to staging",
            "input_schema": {
                "type": "object",
                "properties": {
                    "branch": {"type": "string", "description": "Branch name"},
                },
                "required": ["branch"],
            },
        },
    ],
)
print(agent.id)
```

The printed value starts with `agent_`. You need it for the next step, creating a session for that agent. The session then gets its own ID, which starts with `sesn_` and is what you use to send messages and read events.